Content Quality Rule 12 in the S&P Global tear-sheet skill, from the anthropics/financial-services repository, tells Claude to differentiate earnings highlights by audience. Its premise is that the same earnings call produces different takeaways for different readers. Equity research wants segment-level performance and consensus beat/miss. Investment banking (IB) wants margin trajectory and strategic commentary. Sales/BD wants strategic themes that create conversation angles. The same bullets are not to be reused across tear sheet types.